The `managed-agents-onboard` subcommand of the `claude-api` skill takes the form of an interview and finishes by emitting runnable code in your language for Claude Managed Agents (beta).

```text
/claude-api managed-agents-onboard
```

During the interview, the skill explains the mental model of Agent configs versus Sessions, templates an agent config, configures environments and tools, and sets up the session loop. It also covers the mandatory rule that each agent is created once while a session is created for every run.